**Q: I'm building an "Analyze everything" button. On click, my backend should launch a Managed Agents workflow run. How do I submit the workflow definition?**

You don't submit one. In Claude Managed Agents (beta), no API call starts a dynamic workflow run. Your client describes the work in a `user.message`, and the agent both writes the workflow and decides whether to start a run.

For the button, send a `user.message` that describes the job. That message can ask for a run outright, for example: "Scan the whole repository, and use a workflow run for it."

The agent needs workflows enabled first, shown here in TypeScript:

```typescript
multiagent: { type: "multiagent_20261001", workflows: { type: "enabled" } }
```

Its system prompt should also say which tasks call for a run. Every agent in a run uses tokens, so set a session budget.